**Decision guide: what to do after hitting a usage limit in Claude Code**

This guide is for individual Pro, Max, and Ultra subscribers. Start by identifying which limit could have stopped you. Pro has a five-hour session limit and a weekly limit. Max has both of those plus a separate weekly limit for Fable. Ultra has a general weekly limit and the separate weekly Fable limit, and a verified Ultra account has no five-hour session limit.

**You want to keep going on your current plan.** Enable usage credits, which let you continue using Claude past a plan limit:

- Pro: after the five-hour session limit or the weekly limit.
- Max: after the five-hour session limit, the general weekly limit, or the weekly Fable limit.
- Ultra: after the general weekly limit or the weekly Fable limit.

**You face an intensive coding sprint.** Switch to a Claude Console account and purchase API usage credits. Subscribers on all three plans have this option.

**You run out consistently.** Consider a larger plan. Pro users who need more capacity for larger repositories can upgrade to Max, and Max users can upgrade to Ultra.

**The work can wait.** Pause until your usage limits reset.

One resource won't help here. Max and Ultra plans include monthly API credits, but those can't be spent in Claude Code or in the Claude apps, and they can't be used for usage credits either.